**Two details a developer won't be given**

Which user profile holds the existing connection? Which Claude organization is a given profile linked to? The error doesn't answer the first question, and Anthropic doesn't show the answer to the second, when a link conflicts in the beta of Claude Platform OAuth linked billing. All the developer learns is the occupied side, from whether `error_description` opens with `This user profile already has an active connection` or `This organization already has an active connection`. Both openings belong to the error `user_profile_already_linked`.